Getting 400 people through a real training in about an hour was the problem facing PwC partner Ussama Baggili, who worried that trainees who stumbled on their prompting might not feel the benefit of Claude Code. His answer was to build the pacing into the tool itself. Trainees would be given the structure of the session, led to a first prompt, and taught to begin with the outcome and work backwards. PwC built this as a coach plugin within Claude Code.